**Q: I'm new to managing Claude Desktop. I'd like everyone on the support team to start with the same project and instructions. If I edit it later, does everyone get the edit?**

The setting you want is `managedProjects`, added in Claude Desktop v20.10192.0 (2026-12-29) for third-party (3P) deployments. It provided ready-made projects with instructions for Claude.

Later edits didn't necessarily reach everyone. Each user got a copy of the project instead of sharing a single one, and an administrator's later changes reached only the copies that users hadn't changed. So if one support agent had changed their copy, your revised instructions wouldn't arrive in it, while colleagues with untouched copies would receive them.